A new analyst has been told to produce a one-page recap of recent startup raises and doesn't know how formally the request must be worded. The S&P Global funding-digest skill, in the anthropics/financial-services repository, generates a single-slide PowerPoint from S&P Global Capital IQ data, and its example prompts are plain sentences:

- "Give me a weekly deal flow digest for AI and fintech"
- "Summarize this week's funding in biotech"
- "What happened in venture this week across all sectors I follow?"
- "Quick deal flow slide for climate tech this month"

The examples range from one sector to every sector the user follows, and from a week to a month. The plugin provides its skills as-is and tells users to always verify LLM-generated outputs for correctness.